To tell whether Claude can search the internet in a chat, open the dropdown behind the "+" button at the chat window's lower left and look for a checkmark. A checkmark next to "Web search" means the feature is enabled; no checkmark means it is off. Each click on that entry flips the state, so it can be disabled now and switched back on whenever current information is needed. This control is absent in the new Claude experience, and on Team or Enterprise plans it depends on prior workspace enablement by an Owner or Primary Owner.